**`isClaudeCodeForDesktopEnabled` set to `false`**

`isClaudeCodeForDesktopEnabled` changed in Claude Desktop v1.44121.1, released 2026-09-02, for third-party (3P) deployments. With the value `false`, the app no longer started Code sessions even if asked directly, Preview no longer scanned projects for a dev server, and the computer was no longer offered for Remote Control. A Code session requested anyway showed "Code sessions are turned off by your organization" instead of a retry prompt.